**The `[model]` parameter in the Claude Code Migration Kit**

`[model]` is the explicit parameter through which every post-feasibility prompt (01–06) in Anthropic's Claude Code Migration Kit receives the models the user has chosen. The choice is made at the feasibility gate. The report from `prompts/00-feasibility.md` recommends a model tier for each phase with one line of reasoning, but the prompt, written in the user's voice, describes the selection as "a decision I make at this gate, not a default."